**Is bucket registration safe to run on every deploy?**

*Our pipeline reruns all its steps each time, and I expected a repeat call to hand back the same record.*

A repeat call is refused, because Anthropic doesn't accept a second registration of the same bucket for customer-owned storage in Enterprise Frontier Safeguards (EFS, in beta). To locate the record that already exists, list your organization's External Storage (Anthropic's records of your buckets) through the Admin API:

```http
GET /v1/organizations/external_storage
anthropic-version: 2026-10-21
anthropic-beta: efs-2026-10-01
authorization: Bearer $ANTHROPIC_AUTH_TOKEN
```

The token needs the `org:admin` scope and must belong to an account with the admin role. Find your bucket in the list and reuse its `estrg_` ID in the remaining steps.